**Capitalizing a connector name in Claude for Government**

An admin can type capital letters in a connector name in the Claude for Government Admin Console, which has allowed them since release 2026.11.06.1. Editing an existing name just to alter its capitalization carries a cost, since members may lose their tool choices for that connector and be asked to reconnect. When a name contains capitals, Compliance API connector events carry the typed form in a field called `display_name`.